A ceramicist in Bristol invoices in pounds, but one of her card payouts arrives in euros. She wants to know how it will appear next to the rest of her figures. Under the currency and locale rule in Anthropic's Small Business plugin, skills emit amounts in the business's stored `Currency`, the ISO 4217 code in the `## Business context` block. For the ceramicist that is GBP.

A processor that settles in another currency is handled differently. The rule's own example is a Stripe payout in EUR to a GBP business. Such an amount is shown in its own currency with the settlement currency named, and it is never silently converted. Her sales figures therefore carry the `GBP` prefix, while the payout line stays in euros and is labelled EUR.